**Q: Steps to deploy market-researcher from anthropics/financial-services as a managed agent?**

Export three environment variables, then run the deploy script from the template's directory, `managed-agent-cookbooks/market-researcher`:

```bash
export ANTHROPIC_API_KEY=sk-ant-...
export CAPIQ_MCP_URL=... FACTSET_MCP_URL=...
../../scripts/deploy-managed-agent.sh market-researcher
```

`ANTHROPIC_API_KEY` holds your API key. `CAPIQ_MCP_URL` and `FACTSET_MCP_URL` hold the MCP URLs for CapIQ and FactSet, the two read-only connectors that the template gives to `comps-spreader` and the orchestrator. The argument `market-researcher` is the template's slug. The script `deploy-managed-agent.sh` uploads skills, creates the leaf workers and calls `POST /v1/agents` with the resolved config. Because the path `../../scripts/` is relative, the command as written works from the template's own directory.